**`quota_auto_resume_disabled` (Claude Code `Notification` hook matcher)**

`quota_auto_resume_disabled`, available in Claude Code v2.1.234 or later, fires when Claude Code stops waiting for a claude.ai usage limit and does not continue your task. The causes are:

- `autoContinueAtUsageLimit` turned off or the reset moved more than 24 hours away during a wait Claude Code started on its own.
- The continued task kept hitting the limit.
- The continuation was blocked before it reached the model.

It does not fire when you press `Esc` or `Ctrl+C`, or when you pick **Don't continue automatically**.